Developers building a skill for lawyers are told by the Claude for Legal README to check it before publishing, using the QA that Anthropic's repository supplies. The README calls it "the review a lawyer would do if they could read code." First-party Claude for Legal plugins and community skills face this same design review, which is run with the slash command `/legal-builder-hub:skills-qa`.